An infrastructure engineer has made her agent's cloud machine boot quickly, yet the agent still sits idle while code and packages download. She wonders whether others have found this as stubborn. Scott Wu, CEO of Cognition, told Anthropic that Cognition has rebuilt VM sandboxing for Devin, its AI software engineer, many times. The VM is the virtual machine in which the agent works. Wu framed the question as how fast the VM is ready from the moment the agent is kicked off, and he called it a really hard problem "because it's not just the actual spin up." The agent also has to be ready to go with the latest code, the latest dependencies, and the right repos.